**The `workspace` PVC on the `cma-dispatcher` direct path**

On the direct path, where `cma-dispatcher` creates each CMA session's Kubernetes Sandbox itself, the `workspace` PVC (persistent volume claim) backs the worker's `/workspace` mount and is owned by the Sandbox. It survives a suspend, is rebound when the Sandbox resumes, and is deleted together with the Sandbox. Setting `-workspace-claim-size 0` replaces the PVC with an explicit emptyDir, and `/workspace` then dies with the suspended pod.